**We want to reread a flagged conversation in two months**

*Our reviewers hold a look-back meeting every other month. Will the prompts and responses still be in the S3 Case bucket by then?*

Don't count on it. In Enterprise Frontier Safeguards (beta), Transcripts, the readable message copies under `transcripts/flagged/`, expire after up to 30 days in an Amazon S3 Case bucket. Safety Cases, Safety Notices and your responses last much longer, 2,555 days (about 7 years) by default, so at the meeting you'd likely find the case without its Transcripts.

Copy the Transcripts you need to other storage before they expire. Editing the bucket's lifecycle rules is the wrong fix: a bucket that lacks a required rule, or adds an expiry rule, fails **Test setup** or a later check.